A sales operations analyst at a logistics company is curious about a pipeline review tool, but his Salesforce administrator is out for the week and nobody else can set up a new connection. He wants to know whether he can see it work before then.

He can. The Sales Analytics Agent plugin on the Claude marketplace offers four ways to get data into a Salesforce pipeline review. Two are live connections: the Salesforce server that ships with the plugin, or the CLI, a command-line interface. The other two need no connection at all. He can try a sample, or he can supply a redacted CSV, a comma-separated file. This week he can start with the sample or a redacted CSV, and once the administrator returns, the team can choose between the included server and the CLI.